Two components, `token-efficiency-audit` and `token-efficiency-expert`, appear together as the contents of a single plugin in the Claude marketplace. Both are named in the part of the listing that shows what the plugin includes. They belong to Token Efficiency Audit, the plugin that audits and optimizes token usage across skills, scheduled tasks, plugins and MCP connectors.